Since lunch, every `ant` CLI command that Chidi runs for his invoice-parsing service has used a client's Claude workspace. At lunch he ran `ant auth login --profile other-ws`, and that sign-in made `other-ws` the active profile, the one used by any command that doesn't name a profile. To change the active profile back, he runs:

```bash
ant profile activate default
```

When he needs the client's workspace again briefly, he can leave the active profile alone and name the other one for a single command:

```bash
ant --profile other-ws models list
ANTHROPIC_PROFILE=other-ws ant models list
```

After either line, later commands still use `default`. The variable form has a limit: `ANTHROPIC_API_KEY` or `ANTHROPIC_AUTH_TOKEN` in the environment takes precedence over a profile named by `ANTHROPIC_PROFILE`. `ant auth status` confirms which profile and workspace are active.